Players of a tabletop campaign companion complain that the final events of a game night are sometimes forgotten. The app's cleanup job deletes the session right after the last dice roll.

On self-hosted Claude Managed Agents, the campaign notes live in a memory store, and any changes the sandbox hadn't saved at deletion time can't be recovered. The cleanup job should leave time for that save:

1. Point the client at your server; in cURL samples, use `$ANTHROPIC_BASE_URL` in place of `https://api.anthropic.com`, or your credential goes to Anthropic.
2. Hold off until the session isn't `running`, since the server can otherwise refuse to archive it.
3. Copy needed `/workspace` files, such as maps, because archiving removes the volume.
4. Archive the session.
5. Let 2 minutes pass, then delete it.